Acting on a live Zoom meeting can mean using in-meeting controls, editing or removing a live meeting message, updating a livestream or its status, adding or deleting a meeting app, or updating a participant's Real-Time Media Streams (RTMS) app status. Zoom exposes an API for each action. The classic OAuth scopes tied to these APIs, as recorded in the partner-built Zoom plugin for Claude (anthropics/knowledge-work-plugins), are `meeting:write` for the user's own meetings and `meeting:write:admin` for all user meetings.